Files in a multi-agent setup can stay exposed after an operator pauses just the agent that misbehaved. If that agent ran as a subagent on a self-hosted Claude Managed Agents server, the `/workspace` volume of the agent directing it gets no protection from that pause. The directing agent is called the coordinator, and a pause doesn't cover a coordinator unless the coordinator itself was paused.